Marcus teaches an evening programming course and wants the smallest possible example of a program that offers tools to an AI host over standard input and output. It has to fit on one slide.

In v2 of the MCP (Model Context Protocol) TypeScript SDK, that program has two parts. A `createServer()` function builds a `McpServer` with a name and version, registers tools on it and returns it. The function itself is then passed to `serveStdio`:

```typescript
import { McpServer } from "@modelcontextprotocol/server";
import { serveStdio } from "@modelcontextprotocol/server/stdio";

function createServer(): McpServer {
  const server = new McpServer({ name: "example-mcp-server", version: "1.0.0" });
  // register tools here
  return server;
}

serveStdio(createServer);
```

`McpServer` comes from `@modelcontextprotocol/server` and `serveStdio` from `@modelcontextprotocol/server/stdio`. The SDK v2 guide in Anthropic's mcp-builder skill notes that the developer never calls the factory directly, because `serveStdio` calls it once for the stdio connection.